Run prompt cache comparisons on the Claude Messages API between requests sent close together in time. A long gap can leave the API with nothing to compare against, because the record that it kept of the earlier request lasts only briefly. That record is the cache diagnostics fingerprint, found through the `previous_message_id` value in the `diagnostics` object, and its short lifetime is one of the feature's limitations.